**Am I right that the Learning Output Style plugin won't make me type out config files and routine CRUD code?**

Yes, that matches how the plugin is described. The Learning Output Style plugin for Claude Code sorts code into two groups. One group is code worth writing yourself, which covers algorithm choices, design patterns and data structures. The other is boilerplate that Claude should handle directly, which covers configuration, CRUD operations (create, read, update, delete) and obvious implementations. A configuration file therefore falls on Claude's side, while the choice of a data structure or an algorithm is the kind of thing that the plugin treats as yours to write.